Safely writing test data in TDengine IDMP is one of the tasks assigned to the attribute skill of the IDMP Plugin for Claude. Someone who needs to evaluate an expression, reserve a name, check history, or read an attribute's definition and value would turn to the same skill. In the plugin's marketplace listing it appears as `idmp-attribute`.